"How do I get Claude's attention from the page itself?" asks Mei, a designer looking in her browser at layout options she published from Claude Code. The page is an artifact, a live web page on claude.ai, and its comment threads have a way to reach Claude. In a thread, she can send a comment with the **Send to Claude** checkbox selected, or she can mention `@claude` in the comment. Either action activates the thread, and Claude can reply to or resolve only a thread she has activated.

Only people who can edit the artifact can send a comment to Claude. A teammate who was given just the **Commenter** role can leave notes but can't direct one to Claude. Working with artifact comments requires Claude Code v2.1.221 or later.